The direct messages setting in Claude Tag lets an Owner turn off DMs with Claude for the whole organization. It covers the Slack direct messages that members send to `@Claude`, including the one-to-one DMs that, for a member with a connected Claude account, run on that member's own claude.ai account. The role that can disable them is Owner, and the change applies organization-wide.